**When is it worth going above the default effort in Claude Code?**

*Experienced user here. I mostly stay on default effort in Claude Code. What justifies turning it up, and should I jump straight to the top?*

Two situations justify it. The first is a task that you know should take a long time and require many turns and double-checking. The second is a task you cannot quickly check yourself, where you want the model to do more self-checking as it works.

Don't jump to the top. Effort sets how many resources the model spends, so raise it in steps: go up one level, rerun the task, and stop raising it when the model starts finishing the things you think it should.